# Why prompt caching pays less in short Claude Managed Agents sessions

Prompt caching lets a request reuse a prompt prefix that an earlier request already sent, so those tokens are billed as a cache read. In Claude Managed Agents, the service applies caching itself. Its value is therefore estimated by pricing the same requests two ways, with and without caching, and dividing the uncached cost by the cached cost. That ratio is the caching factor.

Anthropic computed it for Claude Haiku 5.5 on an internal set of 79 scripted agent tasks run as Managed Agents sessions. With each session priced by itself, the uncached cost was 1.7 times the cached cost. On the token counts as recorded the factor was 1.9, since each task ran five attempts side by side and those attempts read one another's cache entries.

Session length explains the modest figure. The median session had 4 requests. Most input tokens came in as tool results on the second or third request, which left time for only one or two cache reads before the session ended.

Prompt length sets a second limit, because a prompt must reach the model's minimum cacheable length before it can be cached:

| Model | Minimum cacheable prompt |
| --- | --- |
| Claude Haiku 4.5 | 4,096 tokens |
| Claude Haiku 5.5 | 512 tokens |

On the same task set, Claude Haiku 4.5 left 80% of its requests uncached, and every one of those had a prompt of roughly 4,100 tokens or fewer.